The page claude.ai/science shows a user whether Claude Science is turned on in Claude. Claude Science is the part of Claude that adds tools for scientific research to chats. On Team and Enterprise plans, a user may be unable to add it, and in that case the person to ask is an Owner.